"How to build a RAG system using Claude and MongoDB" is a Claude Cookbook tutorial written by Richmond Alake and published on March 6, 2024. It builds a chatbot that is prompted to take the role of a venture capital tech analyst. The design is a naive RAG system. RAG (retrieval-augmented generation) means that Claude writes its answer from context retrieved out of a database, which here is MongoDB. The chatbot's knowledge source is a collection of tech news articles.